"Pricing structure" is one of the common win/loss patterns listed by the competitive-brief skill in Anthropic's product-management plugin. According to the skill, this pattern is not always a matter of the winning product being cheaper. Sometimes a different pricing model simply fits the buyer better, and the skill's example is per-seat pricing compared with usage-based pricing.